# Side by side: Safety Cases API setup on AWS and on Google Cloud

Two cloud platforms offer the beta Safety Cases API, the part of the Compliance API that lists, reads, and responds to the Safety Cases that Anthropic sends an organization. Both grant access through IAM, and both need the Compliance API turned on first.

| | Claude Platform on AWS | Claude Models on Google Cloud (Anthropic managed) |
| --- | --- | --- |
| What the caller needs | The IAM actions for Safety Cases, plus the two AWS STS actions that every caller needs | The IAM permissions for Safety Cases, which `roles/claude.admin` includes |
| Reach of the grant | Every workspace | Every workspace |
| Credentials | AWS credentials | Google Cloud credentials |
| Base URL | Any region's | The one without the workspace, followed by the API's path |
| Workspace in the request | The `anthropic-workspace-id` header isn't needed | Left out of the base URL |

**Where they agree.** A grant on either platform spans all workspaces, so limit who receives it. Samples written for the Claude API send its credentials to `https://api.anthropic.com`, and each one needs the platform's own credentials and base URL in their place. To test access, list Safety Cases. A 200 response shows that the caller can list them, including when the list holds nothing.

**Where they differ.** On AWS, the region is a free choice, because each regional base URL returns the Safety Cases of all regions. On Google Cloud, the point to get right is the URL's form: start from the base URL without the workspace and append a path such as `/v1/compliance/review/cases`.